**Setting it up without writing JSON**

Oliver handles IT part-time for a small publishing house that keeps its website on GitHub. He would rather click through a form than edit configuration files, and he wants to confirm that things work before saving.

The in-app configuration window of Claude Desktop on third-party inference can add the local GitHub connector, the GitHub server bundled in the app. Oliver opens **Connectors**, selects **Add server**, and picks **GitHub** under **Built-in servers**. If he registered an OAuth app or GitHub App, he enters its client ID. **Test this connection** verifies that the bundled server starts and lists its tools, and **Save Changes** finishes the job.

The form has fields for client ID, GitHub Enterprise Server URL, toolsets and read-only. It has none for `scope`, so non-default OAuth scopes have to be set through exported JSON or a device-management tool.